Priya manages a small design studio with shared desks, and she wants an internal tool that lets colleagues book a spot for the day, move the booking, or cancel it. She is building it on Zoom and needs to know which permission to request.

The partner-built Zoom plugin in the anthropics/knowledge-work-plugins repository includes a reference of Zoom's classic OAuth scopes, drawn from Zoom's developer docs, at `skills/oauth/references/classic-scopes.md`. A scope is a named permission that an app asks for. The one that fits her tool is `workspace:write`, described as "Edit workspace reservation information". It has four associated APIs:

- Create a reservation
- Update a reservation
- Delete a reservation
- Update workspace settings

Booking, changing and cancelling a desk map onto the first three, so Priya requests `workspace:write`.